srt-proxy, the standalone HTTP proxy of Anthropic's Sandbox Runtime, can send allowed requests through a parent proxy given with `--parent-proxy`. Three `X-Deny-Reason` codes relate to it:

| Code | Status | When |
| --- | --- | --- |
| `parent_refused` | 403 | The parent answered the CONNECT with 407 or any 403 other than `403 unlisted` |
| `parent_unavailable` | 502 | The tunnel did not open for another reason, or failed before a response; the request may have been sent |
| `tunnel_required` | 403 | With `--parent-proxy`, a request of any method was sent without a CONNECT |